**Can adding a user profile ID partway through a Claude conversation affect it?**

*We just rolled out user profiles for companies that buy API access from us, and some had chats already in progress.*

Yes, it can. Those companies have `passthrough` user profiles, the `access_type` for customers who buy API access from you. On the Claude API, switching to or from a `passthrough` ID mid-conversation can cost the conversation its earlier thinking blocks. That includes going from no ID to the `passthrough` ID. Expect this in conversations that were underway when you began sending the ID, and send it anyway. After that, keep the same `passthrough` ID on every request in a conversation.